**MCP tasks for helper agents on Bedrock**

Greta's lab runs an analysis agent on Bedrock with telemetry switched off. Its helper agents call an outside tool server for simulations, and she wanted those calls handled as tasks in her setup too.

The feature is MCP tasks, where MCP is the Model Context Protocol that connects such servers. Version 0.3.347 of the Claude Agent SDK for TypeScript added MCP tasks for subagents, and also on Bedrock, Vertex and Foundry or with telemetry off.

Two conditions apply to the session: it has the variable below set, and it uses streaming input.

```
CLAUDE_AUTO_BACKGROUND_TASKS=1
```

Greta upgrades to 0.3.347 or newer, sets the variable and switches her app to streaming input. A session that lacks either one falls outside what that release added.